AnythingMCP, a plugin in the Claude marketplace that exposes business APIs to Claude as MCP tools, puts the choice of access into its sign-in step. While signing in, the user selects exactly which MCP servers Claude may reach. According to the listing, that selection is not fixed: the user can change it or revoke it at any time, and no reconnect is needed to do so.